"Production-shaped agent" describes the calendar agent that a developer ends up with in Anthropic's Claude API tutorial "Build a tool-using agent". Three abilities separate it from the tutorial's starting point, a single hardcoded tool call. It works with multiple tools, such as `create_calendar_event` and `list_calendar_events`. It handles parallel calls, where one response contains several tool requests. It also deals with errors: a tool that raises an exception has its message returned to Claude with `is_error: true`, and the program keeps running.